**Comparison: Messages API requests with and without message threads**

Message threads is a Messages API feature that Anthropic announced on November 2, 2026 as available in public beta on the Claude Platform. These points set it beside the ordinary way of sending requests.

**Request contents.** An ordinary request repeats the whole conversation history. With message threads, requests after the first carry only what is new.

**Time to first token (TTFT).** TTFT is the delay before Claude begins responding. Anthropic's November 2, 2026 announcement gave one measurement: with message threads on by default for most Claude Code users, median TTFT fell by about 35% for requests of 500k to 1M tokens.

**Computer use agents.** Without the feature, screenshots are re-uploaded on every turn. With it, they stay with the thread.

**Long-running coding agents.** Each tool result or file edit adds to the conversation. Anthropic counts these agents among the active, latency-sensitive sessions for which message threads is best, alongside computer use agents.

**Document- and image-heavy workflows.** Anthropic lists these as a good fit too, since their requests are made smaller.

**Token usage.** Here the two approaches do not differ. Claude reads the full conversation every turn in both cases, so the smaller requests of message threads use the same number of tokens.